**The supplier-caused flag: where quality hands off to purchasing**

Anthropic's claude-for-manufacturing plugin, published in the anthropics/claude-plugins-official GitHub repository, links its skills through handoff contracts. Each contract defines the shape that one skill emits and another consumes. The supplier-caused flag, at contract version 2, is emitted by `root-cause-capa` and consumed by `supplier-quote-request`. It belongs to Chain 5, named "supplier-caused escape to alternate source", where an escape means that nonconforming parts reached a customer.

No other handoff in the plugin crosses from one area into another, and for that reason its schema is defined explicitly. The contract describes itself as the plugin's cross-area proof point: a quality finding automatically starts a sourcing action. According to the contract, this essentially never happens today, because quality and purchasing sit in different systems and different departments.

Crossing that boundary is also what makes the flag the most consequential payload among the plugin's contracts. A supplier-caused determination says that a vendor caused a defect, and it launches a search for an alternate source, so the contract calls it "a commercially significant claim". Chain 5 waits for a human owner before anyone acts on the flag. The owner's approval travels inside the payload, and the consuming skill is not left to assume it.

The chain's headline metric is time from escape to alternate-source RFQ (request for quote) issued. Ownership of that metric is split into two consecutive segments. Detection and investigation runs from `escape_detected_at` to `determination_made_at` and belongs to `ncr-writeup` (detection and containment) and `root-cause-capa` (investigation). The sourcing handoff runs from `determination_made_at` to `rfq_issued_at` and belongs to `supplier-quote-request`.